**Color Palette Generator has a "Verified" label in the Claude marketplace. That means Anthropic made it, right?**

No. The Color Palette Generator plugin is made by Pagespool. "Verified" is the plugin's developer tier, and the marketplace defines it in these words: "Verified plugins come from developers whose identity Anthropic has verified." The label therefore tells you that Anthropic has verified the identity of the developer behind the plugin. Authorship is shown in a separate line of the marketplace listing, which reads "Made by Pagespool."